**Where do I get the `outcome_id` in Claude Managed Agents? It isn't in the event I sent.**

Read it from the session's event stream. The `user.define_outcome` event that you send, which sets a task and its grading rubric, has four fields: `type`, `description`, `rubric` and the optional `max_iterations`. The server assigns `outcome_id` and `processed_at`, then echoes the event back on the stream with both values attached. You supply neither. The grader's events, such as `span.outcome_evaluation_start` and `span.outcome_evaluation_end`, also carry `outcome_id`, so the value from the echoed event lets you match grading activity to the outcome.